Sketching the architecture for a greenhouse-monitoring dashboard, a developer has two lists on a whiteboard: things that happen at deploy time and things that happen when a grower asks for a report. She is unsure where each piece of her AI assistant should go.

Claude Managed Agents recommends a split along the same line. The control plane, which means creating and updating agents and environments, is owned by the `ant` CLI. Their definitions live in version-controlled files synced with `ant apply`. The data plane, which means running sessions with the stored agent ID, is owned by application code.

Her Ruby app, using the `anthropic` gem, therefore only starts sessions:

```ruby
session = client.beta.sessions.create(
  agent: stored_agent_id,
  environment_id: stored_environment_id,
  title: "Humidity report"
)
```

The two variables are IDs that she stored earlier. In-code creation is for resources that must be provisioned programmatically.